**Q: We archived a few vaults last week, and now they're missing from my Terraform vault listing. I'm guessing archived ones get hidden unless I ask for them. Is that what's happening?**

Yes, that is the default behavior. The `anthropic_beta_vaults` data source in the Anthropic Terraform provider (`anthropics/anthropic`, in public beta) has a Boolean argument, `include_archived`, that controls whether archived vaults appear in the results. It defaults to `false`, so archived vaults are left out unless you set it to `true`:

```hcl
data "anthropic_beta_vaults" "with_archived" {
  include_archived = true
}
```

With that setting, the read-only `items` list includes archived vaults too, and each one's `archived_at` attribute shows when it was archived.